**Sending Claude Desktop users to a My Domain login page**

Users connecting Claude Desktop to Salesforce can be sent to their org's My Domain login page instead of the shared Salesforce login page. The admin supplies the My Domain URL, for example `["https://yourorg.my.salesforce.com"]`, as a replacement for `https://login.salesforce.com` and not as an addition, because exactly one URL must be entered. The value belongs in the **Authorization server** field of the `salesforce` MCP server entry.